The winter release is on the calendar, and Aiko, the only marketer at a twelve-person analytics company, needs graphics for it. In the fall she saved her design steps in Claude. Her instinct now is to scroll back to the old conversation and copy pieces out of it.

She can skip that, because the saved steps are a skill, a process written down for Claude, which she named launch-design-process. To use it on the next launch, Aiko starts a new chat in her brand project, where each chat uses the files and instructions stored there. She names the winter launch and types `/launch-design-process`. Claude can then apply the same process to the new launch. Before using or sharing the design, she compares each quote, number and line with the file it came from.